In a real-estate app, buyers ask follow-up questions about listings in a chat that requests Claude Opus 5. The backend has a simple habit: if Claude Opus 5 declines a message, it retries on `claude-opus-4-8`, shows the reply, and then points the buyer's next message at Claude Opus 5 again. The developer is unsure whether that last step is right.

Claude Platform recommends otherwise. After a fallback model, meaning the model that takes over a refused request, has answered, later turns should stay with it. Here the buyer's follow-ups go to Claude Opus 4.8.

Server-side fallback handles this through sticky routing, and client-side fallback handles it through its fallback state. With a hand-written retry like this one, the backend keeps sending `claude-opus-4-8`. Note that Claude Opus 4.8 runs without thinking when `thinking` is absent, so send `{"type": "adaptive"}` if thinking is wanted.